**Plumbing you can skip: three built-in conveniences of the Anthropic C# SDK**

.NET developers often start writing glue code that the Anthropic C# SDK for the Claude API already provides. The three recipes below share one client:

```csharp
using System;
using Anthropic;
using Microsoft.Extensions.AI;
using ModelContextProtocol.Client;

AnthropicClient client = new();
```

**Need: a library expects the `Microsoft.Extensions.AI.Abstractions` chat interface.** Skip the custom wrapper. The SDK implements that library's `IChatClient` interface, which makes `AnthropicClient`, and also `Anthropic.Services.IBetaService`, usable with libraries built on those core abstractions. Pass a model ID to `AsIChatClient`:

```csharp
IChatClient chatClient = client.AsIChatClient("claude-opus-5-6")
    .AsBuilder()
    .UseFunctionInvocation()
    .Build();
```

**Need: Claude should have the tools of an MCP server.** Tools from the MCP C# SDK, whose library name is `ModelContextProtocol`, work directly with an `AnthropicClient` exposed as `IChatClient`. Connect an `McpClient` to the endpoint, spread its tool list into `ChatOptions`, and send the prompt with those options:

```csharp
McpClient learningServer = await McpClient.CreateAsync(
    new HttpClientTransport(new() { Endpoint = new("https://learn.microsoft.com/api/mcp") }));

ChatOptions options = new() { Tools = [.. await learningServer.ListToolsAsync()] };

Console.WriteLine(await chatClient.GetResponseAsync("Tell me about IChatClient", options));
```

**Need: every message batch, however many pages the list spans.** No paging loop is required. Calling `Paginate()` on the first page yields an `IAsyncEnumerable`, so you read it with `await foreach` while the SDK fetches additional pages as needed. This recipe uses the `AnthropicClient` itself:

```csharp
var page = await client.Messages.Batches.List();
await foreach (var item in page.Paginate())
{
    Console.WriteLine(item);
}
```